**Q: Is there a short list of tips from someone non-technical who has actually automated work with Claude Code?**

Adam Ward, a field marketer on Anthropic's marketing team, gave four best practices in an August 24, 2026 article about the personalized weekly digest he sends sales reps with Claude Code. His first is to start small, with something you already do by hand. The second is to write instructions in plain language and version each document. Third, he suggests piloting with a small, committed group. The fourth is to improve the prompt through feedback, folding in each correction as an explicit rule. Ward drew these tips from his own experience building that Monday briefing for account executives.